**Seeing the members of a workspace with the Claude API**

To see which members a workspace has, a developer working with the Claude API's beta organization endpoints sends a GET request to that workspace's `members` path. The workspace's ID goes where `{workspace_id}` appears:

```
GET /v1/organizations/workspaces/{workspace_id}/members
```

No `{user_id}` segment is part of this request path. The endpoint that answers it is named List Workspace Members.